A getter name in the Zoom Windows Meeting SDK does not always predict the exact name of the type it returns. For captions, the call is `GetMeetingClosedCaptionController()`, yet the result is an `IClosedCaptionController*`. For emoji reactions, `GetMeetingEmojiReactionController()` yields an `IEmojiReactionController*`. In both cases "Meeting" is in the method name and absent from the interface name, unlike `IMeetingAudioController` from `GetMeetingAudioController()`. These pairings appear in the Zoom plugin in Anthropic's knowledge-work-plugins repository.